A developer at an event planning company is starting an app meant to put text into emails that staff compose in Zoom. He wants it to declare what it needs at startup and to tell whether it is running in the mail view or outside Zoom.

The Zoom Mail reference in the partner-built Zoom plugin for Claude (Anthropic's knowledge-work-plugins repository) initializes a mail plugin with the Zoom Apps SDK's `config` call. The response's `runningContext` is "mailTab" when the app runs in Zoom Mail, and the example treats an error from the call as a sign that the app is not inside the Zoom client:

```javascript
let sdk = window.zoomSdk;

async function init() {
  try {
    const configResponse = await sdk.config({
      popout: true,
      capabilities: ['insertContentToMailActiveEditor'],
      version: '0.16'
    });
    console.log('Running in context:', configResponse.runningContext);
  } catch (error) {
    console.error('Not running inside Zoom client:', error);
  }
}
```